A travel-booking agent built on Claude quietly appends routing notes to each user message before sending it, and it calls tools that look up fares. One corporate client holds its own storage bucket. The developer wants to know whether the appended notes stay out of the client's view, since the client's employees never typed them.

The notes can be visible. Under Enterprise Frontier Safeguards (EFS) on Claude Platform, Transcripts are readable copies of prompts and responses that the customer's team can read in its bucket. They show Claude's responses, tool calls together with their results, and user messages, including text that the platform adds to them. For any request that leads to a Safety Case, the client's team would see the routing notes and the fare lookups with their results. The developer should write that added text with the client as a possible reader.